Min-jun Park runs a two-person law office in Daejeon and already drafts letters with Claude. He wants the same chat window to handle questions about Korean law and to work with the files he keeps for each client.

The Claude marketplace lists a plugin for this called SuperLawyer, built by Law&Company (로앤컴퍼니). Its listing sums up the purpose in one line: "Answer Korean law questions, analyze case documents, and browse your cases." The plugin brings SuperLawyer's expertise in Korean law into Claude conversations.

To set it up, Min-jun opens the SuperLawyer page in the Claude marketplace and uses the "Add to Claude" button. One condition applies: a SuperLawyer account is required, so he needs one before he can use the plugin.